Output drops from $50 to $40 USD per million tokens, and input from $10 to $8, between two Fable models on the Claude API. Prompt caching gets cheaper as well: a 5-minute write falls from $12.50 to $10, a 1-hour write from $20 to $16, and a cache read from $0.25 to $0.20, though read prices vary by model and these should not be applied elsewhere. In each pair, the higher number is Claude Fable 5.1's launch price and the lower one is Claude Fable 5.2's list price.